**MCP connector: release status and platforms**

The MCP connector, which attaches Model Context Protocol servers to agents, belongs to Claude Managed Agents and has beta status. Its beta header is `managed-agents-2026-04-01`. Four platforms offer it, each in beta:

- Claude API
- Amazon Bedrock
- Claude Platform on AWS
- Claude Models on Google Cloud (Anthropic managed)